**Decision guide: when the Zoom plugin's Flutter Video Sessions use case fits**

The Zoom plugin for Claude is a partner-built plugin kept in the anthropics/knowledge-work-plugins repository on GitHub. It helps with planning, building and debugging Zoom integrations, and one of its use cases, Flutter Video Sessions, describes the flow for building custom real-time video sessions inside a Flutter mobile app.

Three conditions point a developer toward this use case.

1. *Who controls the interface?* If the project needs full control over UI/UX, meaning the app does not use the Zoom Meeting UI, the use case applies.
2. *What is the platform?* The flow is meant for iOS/Android mobile session experiences written in Flutter.
3. *Which features are required?* Helper-driven features such as chat, share, recording or transcription are a further reason to follow this path.

A project that matches these conditions then moves through what the plugin calls a skill chain, an ordered list of the plugin's skills to apply. For Flutter Video Sessions the chain has two entries:

1. `video-sdk/flutter`
2. `zoom-oauth`

The order is part of the guidance: `video-sdk/flutter` is listed first and `zoom-oauth` comes second.